**I figured the AI reads each support email and judges its urgency in the email-agent demo's labeling action. Which prompt does it use?**

There is no prompt. The "Label Urgent Customer Support Emails" action (anthropics/claude-agent-sdk-demos) decides with ordinary TypeScript and makes no AI call. An email is urgent when either of two tests passes. One is that `from_address` includes a hard-coded VIP domain. The other is that the lowercased subject plus body contains a listed keyword.

```typescript
const vipDomains = ["@bigclient.com", "@enterprise.com", "@fortune500.com"];
const urgentKeywords = [
  "urgent", "asap", "critical", "emergency", "down",
  "not working", "broken", "immediately", "production issue",
  "security breach", "data loss"
];

const isVIP = vipDomains.some(domain => email.from_address.includes(domain));
const text = `${email.subject} ${email.body_text}`.toLowerCase();
const hasUrgentKeyword = urgentKeywords.some(keyword => text.includes(keyword));
```

Keywords match as substrings, so "down" also matches inside "download".